In the pipeline for a podcast hosting company's MCP tunnel in Claude Enterprise, a developer plans to run Anthropic's signature check against containers that the team rebuilt with the office proxy's root certificate inside.

That check is aimed at the wrong target. An image you build to add a forward proxy's certificate authority (CA) has no signature from Anthropic. The cosign verification applies only to the published release, which includes the `tunnel-gateway` and `tunnel-client` images that your builds start from.

Order the pipeline accordingly. Verify the published images with cosign 3 or later, keep the digests that passed, and use those digests as the base for `docker build`. Then pin the deployment to the digests of your own images.

Upkeep also moves to you: the team that builds these images is responsible for keeping them current.